A website-builder product hands unfinished Claude generations from its front-end server to a background service, and it carries the continuation state in a custom HTTP header. Small landing pages work. Large single-file pages get rejected by an internal proxy for oversized headers.

The state in that header is a resumption token from Resumable Messages (beta, header `resumption-2026-10-08`), which lets a later request continue a stopped turn. The token's size isn't fixed: it grows with the incomplete block, the piece of content that was cut off. A turn that stops deep into a long block returns a larger token.

A token shouldn't be kept in a header or database column that has a size limit, so the product should move it to storage without one and pass only a reference between services. The token also counts toward the request size limit of the resuming request.